**Q: Keyboard shortcut for changing effort in Claude Code? A coworker has one and it does nothing for me.**

The shortcut is Shift+Up and Shift+Down, added in Claude Code 2.1.354 (December 21, 2026) to set effort. Apple Terminal uses a different sequence: press Ctrl+X, then = or -.

Several limits could explain why it fails for you. On clouds it works for the newest models only. It is not available on the Claude apps gateway. It is also not available on the Claude API with telemetry off. If you are in Apple Terminal, try the Ctrl+X sequence first, and otherwise check whether one of those three conditions describes your setup.